The "this session isn't eligible" notice in Claude Code's auto mode doesn't appear for every gateway problem. When a gateway cuts responses short, or rewrites the results of the server's checks into a form Claude Code can't read, you get denials with no verdict in place of the notice. A verdict is the server's safety decision on an action that auto mode checks.